**`BetaSpendLimitIncreaseRequestActor`**

`BetaSpendLimitIncreaseRequestActor` is a type in the Claude API's beta organization Spend Limit Increase Requests resource. It identifies who submitted a spend limit increase request. The type is a union of two alternatives, so the submitter is given either as a `BetaSpendLimitUserActor` or as a `BetaSpendLimitScopedAPIKeyActor`.

```
BetaSpendLimitIncreaseRequestActor = BetaSpendLimitUserActor or BetaSpendLimitScopedAPIKeyActor
```